**I handle billing for our Claude Console organization and can't create an Admin API key. Could I get around that by signing in for an `org:admin` token?**

No, both routes have the same requirement. In a Claude Console organization, you need the `admin` organization role to create a Console Admin API key (the kind starting with `sk-ant-admin...`), and you need it to sign in with the `org:admin` scope.

The `billing` role lets you use the playground and manage billing details, and it doesn't qualify. Of the five Console roles (`user`, `claude_code_user`, `developer`, `billing`, and `admin`), only `admin` opens these two paths. Claude Enterprise organizations work differently and use an Enterprise Admin API key instead.